The label that an administrator sees for a setting in Claude's organization settings can change, and it can differ from one organization to another. The Compliance API identifies a true/false setting by its `name`, for example `analytics_api_enabled`, in an entry whose `type` is "boolean". Such entries share the `settings` array with other typed objects, including Integer and String. That array, together with `api_keys` and `organization_id`, belongs to the response of `GET /v1/compliance/organizations/{organization_id}/settings`, which is marked as follows:

```
"type": "effective_organization_settings"
```